`data` is the array in which a Claude API list endpoint returns its results, and it contains exactly one page of them. That page may be only part of the collection, so further requests can be needed to see the rest. On endpoints that use `page` cursors, the `limit` query parameter caps how many items a page can hold. A request with `limit` set to 10 therefore receives at most 10 items in `data`, however many items exist in total.